**Checking quality during implementation**

Quality checks can wait at the boundary between one stage and the next, or they can run throughout implementation. The first pattern, quality assurance (QA) gates at stage boundaries, belongs to the traditional software development lifecycle (SDLC). The second belongs to the Claude-supported AI-native SDLC, and Claude Academy's playbook describes it under the Test stage as continuous evals, short for evaluations.